Brokers at a real-estate firm complain that the listing assistant's log is unreadable. The developer prints every update whole, so the assistant's sentences are buried among technical objects.

Claude Managed Agents (beta) labels each streamed event with a type, which lets the log pick out what matters. The agent's words come in `agent.message` events. Each has a `content` list of blocks, and the blocks whose `type` is `"text"` hold the words in `block.text`. When the agent calls a tool, an `agent.tool_use` event arrives, and `event.name` says which tool.

In the Python SDK, `stream` is the object opened by `client.beta.sessions.events.stream(session.id)`:

```python
for event in stream:
    match event.type:
        case "agent.message":
            for block in event.content:
                if block.type == "text":
                    print(block.text, end="")
        case "agent.tool_use":
            print(f"\n[Using tool: {event.name}]")
        case "session.status_idle":
            break
```

The brokers then see plain sentences, separated by short lines such as `[Using tool: bash]`.